**A policy error for a marketplace nobody blocked**

Rafael, who maintains developer tooling at a fintech startup, gets a ticket: `/plugin` in Claude Code shows a policy error for a plugin, but the marketplace (plugin catalog) it names isn't on the company's blocklist. In fact, nobody has registered that marketplace on the machine.

The error is real but points at policy for a reason. While any `strictKnownMarketplaces` allowlist is set, or while a `blockedMarketplaces` blocklist names any source other than `skills-dir`, a plugin whose marketplace Claude Code can't find doesn't load, and `/plugin` reports the policy error in place of a not-found error. The usual culprit is a stale `enabledPlugins` entry for a marketplace that was never registered, so Rafael starts by searching the settings for that leftover entry.